Out of habit, the developer of an event-ticketing help bot puts the app's credentials in an HTTP Basic `Authorization` header when calling `auth.claude.com`. That server doesn't read credentials from the header, and its pushed authorization request (PAR) endpoint can refuse a request carrying one.

Claude Platform OAuth, in beta, uses JWT client authentication (RFC 7523) at the PAR, token, and revocation endpoints. The credential is a client assertion: a short-lived JWT that your identity provider (your own signing service) signs and your back end sends to authenticate the OAuth app. It goes in the `POST` body, JSON or form-encoded:

```
client_id=YOUR_CLIENT_ID
&client_assertion_type=urn:ietf:params:oauth:client-assertion-type:jwt-bearer
&client_assertion=SIGNED_JWT
```

This is a variation of `private_key_jwt`: `iss` is the identity provider's issuer, and `aud` is the app's configured audience. Credentials in a URL query string are rejected. A confidential client may send `client_secret` in the body in place of the two assertion parameters.